1 billion+ calls and 1M+ developers are the two numbers used to describe the platform that an Anthropic and Vapi webinar says it is built on. The claim appears on the webinar's claude.com page, directly after the invitation to join a conversation on real-time voice meeting frontier intelligence. The on-demand session that quotes these figures is "Voice and Intelligence: Building the Human Interface for Customer Experience".